"How can it compare my new request with the last one if it doesn't keep the last one?" asks a hobbyist building a birdwatching field-guide chat, puzzled by the word "qualified" attached to the feature. The feature is cache diagnostics, which reports where two consecutive Claude API requests diverged, and "qualified" is its zero data retention (ZDR) eligibility.

The label means three things. Prompts and Claude's outputs are not stored. A fingerprint made of cryptographic hashes and token-count estimates is retained briefly, so that the next request can be compared against it. Restrictions apply to Covered Models.

The comparison therefore runs on fingerprints, not on saved text. A fingerprint exists only for requests that include the `diagnostics` object, for example `"diagnostics": {"previous_message_id": null}` on a first turn. The feature is stable on the Claude API and on Claude Models on Google Cloud (Anthropic managed), for its supported models.